Patent and civil claim charts, chronologies, preparation for depositions, privilege logs and the drafting of briefs are all substantive litigation tasks rather than tracking tasks. A single plugin in the Claude marketplace, Litigation Legal, lists each of them as work it performs in addition to managing the matters, deadlines, holds, demands and outside counsel in a litigation portfolio.